Claude Code 2.1.336 is the earliest version that an organization can rely on to follow Enterprise Admin Console settings in a Claude Desktop third-party (3P) setup. Developers need that version or later, along with the same version of the VS Code extension. Earlier versions either ignore the console or follow only part of it. In-app sign-in with Google, Workforce Identity, or Entra ID needs a later version than 2.1.336, so administrators who use it should prepare in-app sign-in before developers update.